**I just added a repo to Claude Code Review from the admin page and didn't touch any options. It only reviews each PR once by default, doesn't it?**

It doesn't. A repository added from the admin page begins with its **Review runs** setting on **After every push**. Of the three choices, that one produces the most reviews, because each push triggers another and cost multiplies with the number of pushes.

If you want fewer reviews, change **Review runs** for that repository. **Once after PR creation** reviews a pull request when it's opened, reopened, or marked ready for review. **Manual (@claude review)** starts nothing on open or push. For a cost-estimating pilot, use either of those two.